**Selecting text and opening links without a mouse in Claude Code fullscreen mode**

*Question:* I keep my hands on the keyboard all day. In Claude Code's fullscreen mode, is there any way to grab some text or follow a link without reaching for the mouse?

*Answer:* Yes. Version 2.1.348 of Claude Code (December 15, 2026) added two keys for this in fullscreen mode. With the prompt empty, press `Shift+Left`, and a cursor appears that you can select text from. To follow a link, put that cursor on it and press `Ctrl+]`, which opens the link under the cursor. The selection cursor was described for an empty prompt, so clear anything you have typed before pressing `Shift+Left`.